**The approval lock and fail-closed confirmation (Python)**

A `threading.Lock` around the approval step serializes decisions in a Python client for a Claude Managed Agents session with async tools, where the agent keeps working while calls run and several calls can ask at once. A person therefore sees a single approval at a time. The step also fails closed: an exception produces `"deny"`, and `approve()`, which you write, should deny when the client runs unattended.

```python
approval_lock = threading.Lock()

try:
    with approval_lock:
        result = "allow" if approve(call) else "deny"
except Exception:
    result = "deny"
```